**Where Claude Cowork runs and what its sandbox holds**

Claude Cowork is a personal agent that works on behalf of an employee. In his CISO's guide to agentic AI, Anthropic Deputy CISO Jason Clinton places it at the human operator end of the agentic identity spectrum: the person at the keyboard is accountable, and the agent operates in systems that person authorized, increasingly from the cloud. Because it is essentially Claude Code running either locally or inside a hosted interface, he regards its threat model as straightforward.

The system divides in two. Orchestration, MCP calls and outbound network requests belong to an execution environment that may be remote. File and screen access go through a local bridge. The desktop app remains required for local file access, browser use and computer use, since these touch the local machine directly.

Other systems are reached through connectors (MCPs), which have two gates: org-wide enablement by an admin, followed by each user's authorization of their own account. A per-role control makes an enabled connector available to everyone in the role, and identity provider groups can be assigned to roles. The admin's connector choices determine which data is within the agent's reach.

Clinton names one principle that Anthropic holds constant: "the environment the agent loop runs in should never hold a credential worth stealing." In Cowork's remote sessions the loop runs in an isolated, temporary sandbox on Anthropic-managed infrastructure. Connector calls pass through a reverse proxy that injects the real credentials, so authorization tokens never enter the sandbox.

A similar separation supports Anthropic's own engineering. As of July 2026, more than 50% of all code submitted for pull requests at Anthropic came from its internal version of a system like Claude Tag, its shared workspace agent. Clinton attributes its safety primarily to ephemeral VMs kept apart from production keys and accounts, with human review before anything lands.